Reading, searching, and deleting dashboards match three tool names in a blockchain data connector for Claude: `read_dashboard`, `search_dashboards`, and `delete_dashboard`. Listing and deleting query schedules match two more, `list_query_schedules` and `delete_query_schedules`. The connector that carries these five dashboard and schedule tools, according to its Claude marketplace listing, is Allium.